**Two ids after one call: which object has which?**

*Anthropic C# SDK. I see `RequestID` in one snippet and `ID` in another. Same object?*

They sit on different objects. `RequestID` is a property of the raw response, the HTTP-level object you get by calling through `WithRawResponse`, and it holds the request id. `ID` is a property of the `Message` that `Deserialize()` returns from that raw response.

```csharp
using var response = await client.WithRawResponse.Messages.Create(new MessageCreateParams
{
    Model = "claude-opus-5-6",
    MaxTokens = 1024,
    Messages = [new UserMessageParam { Content = "Define recursion." }],
});

Console.WriteLine(response.RequestID);   // request id

Message message = await response.Deserialize();
Console.WriteLine(message.ID);           // the Message's own ID
```

For the request id of a Claude API call, read `response.RequestID`. For the message's identifier, deserialize first and read `message.ID`.